**Long jobs are still running in our current Managed Agents environment, and nobody should edit it anymore. How do I lock it from Go without killing those jobs?**

Archive it. In the Anthropic Go SDK, `client.Beta.Environments.Archive` leaves the environment read-only, and existing sessions continue, so the work in progress is not interrupted. The call takes a context, the environment ID and an empty `anthropic.BetaEnvironmentArchiveParams{}`. Deletion does not fit this case, because `client.Beta.Environments.Delete` works only if no sessions reference the environment, and yours still do.

```go
_, err := client.Beta.Environments.Archive(ctx, environment.ID, anthropic.BetaEnvironmentArchiveParams{})
if err != nil {
    panic(err)
}
```